**Minimum files for a first eval report with `/claude-api build-eval`? I only have one version of my app.**

You need `results.jsonl` and the `traces/` directory, both inside a variant directory named `baseline`. A variant is one version of your Claude app being evaluated, and `baseline` is the starting one.

The report builder expects `results.jsonl` (per-case scores, perf metrics and tags) and `traces/<id>_rep<k>.json` (per-case transcripts) in every variant directory. Writing both is the job of the eval runner, the script that runs your app against each input. For a baseline-only eval, that covers everything. The files that describe a change, such as `change.md` and `change.patch`, start to matter only once a second variant like `v1/` exists.